**I assumed the Checkly plugin for Claude could view status pages but not post anything to them. Is that correct?**

No, it can also create an incident. Checkly MCP, Checkly's official MCP server listed in the Claude marketplace, includes a tool named `create-status-page-incident`. It is one of five tools for status pages and incidents. The other four retrieve information: `list-status-pages` and `get-status-page` for the pages themselves, and `list-status-page-incidents` and `get-status-page-incident` for the incidents on them. This fits the listing's description of the plugin, which speaks of accessing and managing status pages along with monitors, tests and alerts.